**I figured `--format raw` in the `ant` CLI was just another spelling of `--raw-output`. But my list command behaves completely differently with it. Aren't they the same?**

No, these are two separate options of `ant`, the Claude API command-line tool. `--raw-output` has a narrow job: it removes the JSON quotes from string results, the way `jq -r` does.

`--format raw` is an output format. It prints the raw JSON bytes of the response body and does not auto-paginate. On list endpoints it also changes what `--transform` (the GJSON path filter) runs against. The expression normally applies to each item individually, but under `--format raw` it applies to the pagination envelope that wraps the items. If you only wanted unquoted strings, use `--raw-output`.